**Claude sometimes refuses a request, we resend it to a different model, and we pay to cache the whole chat again. Someone said there's a discount for this. How do I switch it on, and is it the same everywhere?**

You're describing fallback credit, a beta feature of Claude's Messages API. The refusal returns a `fallback_credit_token`, and a retry carrying it is billed as though the conversation had been on the second model all along. A beta header enables it, sent on both the first request and the retry.

Valid header values differ by cloud. The Claude API, Claude Platform on AWS, Claude Models on Google Cloud (Anthropic managed) and Microsoft Foundry list four. Amazon Bedrock, Amazon Bedrock (bedrock-runtime) and Claude Models on Google Cloud (Google managed) list two: `fallback-credit-2026-07-01` and `fallback-credit-2026-06-01`.